# Test plan: a Go handler for resumable batch results

This plan covers a Go service that reads Message Batch results from the Claude API and builds follow-up requests for Resumable Messages (beta), the feature that continues a paused turn with a token. Each request in the batch opts in through `"resumption": {"type": "enabled"}` in its own `params`.

| Case | Fixture | Expected behavior |
| --- | --- | --- |
| Paused | `succeeded` result whose message has `Resumption` in `StopDetails`, with type `available` | Read `Token` and queue a resuming request |
| Early stop, no token | Request enabled resumption but stopped without a token | Build no resuming request, and route to the no-token path |
| Third round | Two earlier responses in the same turn | End the request with one `assistant` message holding the `Content` blocks of both responses |
| Nothing complete | Pause before any block finished | Send the token and add no `assistant` message |
| Streaming | Any resuming request | Not streamed, because batches don't support streaming |
| Mid-thought pause | Incomplete `thinking` block with no signature | Treat as normal |

Two cases deserve comment.

The third-round case catches a handler that forwards only the newest response. Claude needs its earlier output to continue, so the blocks from every response in the turn are gathered into a single closing message.

The mid-thought case catches a validator that requires a signature on every `thinking` block. With Resumable Messages enabled, a `thinking` block is signed only when it completes, and an unfinished one has no signature yet.

The JSON names are `stop_details`, `resumption`, `token` and `content`. C# uses the same capitalized names as Go, while Java and PHP write `stopDetails`.